Two data handling statuses describe async tools in Claude Managed Agents, the beta feature that keeps an agent responsive during tool calls. Zero data retention (ZDR) is marked not eligible, with self-hosted Managed Agents under Legacy ZDR as the exception. HIPAA is also marked not eligible. These statuses apply to three endpoints: `/v1/sessions`, `/v1/environments`, and `/v1/agents`.